**What do I need before testing connector sign-up with Claude?**

*I've deployed sign-up with Claude to our test server. Can I just test with my everyday browser session and my usual account?*

Probably not, because the test has specific prerequisites. To check connector sign-up with Claude (a beta) on a test server, you need a browser that isn't logged in to your product; a server may send a logged-in person directly to its permission screen. You also need a Claude account whose email address meets two conditions: it has no account on the test server, and it appears on the test app's **Test users** list. If your usual address is already registered on that server, use a different Claude account.